Artwork should look human-crafted rather than AI-generated, as if a person at the top of their field had spent countless hours on it with painstaking care. Part of meeting that standard is a double-check for overlapping elements and for flawless formatting. Claude is held to this by the canvas creation instructions of the canvas-design skill, located in Anthropic's anthropics/skills repository on GitHub.